**Two upgrades that look alike: a comparison**

Both kinds of version change for Claude's code execution tool come down to a new `type` string in the Messages API request. What happens afterward differs, so it helps to know which kind you are making.

**Kind one: current version to current version.** Suppose a Python service uses `code_execution_20250825` and wants the latest release:

```python
client = anthropic.Anthropic()

response = client.messages.create(
    model="claude-opus-5-6",
    max_tokens=4096,
    messages=[{"role": "user", "content": "Compute the median of 4, 9, 15, 22 and 31"}],
    tools=[{"type": "code_execution_20260521", "name": "code_execution"}],
)
```

Updating the string is the whole job. The versions `code_execution_20250825`, `code_execution_20260120` and `code_execution_20260521` share one set of documented response blocks.

**Kind two: legacy version to current version.** Here the request swaps `"type": "code_execution_20250522"` for `"type": "code_execution_20250825"`. The edit is just as small, yet it crosses a boundary in two respects.

First, capabilities widen. The legacy tool ran Python alone, whereas `code_execution_20250825` and later support Bash commands and file operations. Existing Python execution carries on exactly as before.

Second, the result types change:

| Tool generation | Result types returned |
| --- | --- |
| `code_execution_20250522` | `code_execution_result` |
| `code_execution_20250825` or later | `bash_code_execution_result`, `text_editor_code_execution_*_result` |

An application that parses responses programmatically therefore needs its response handling reviewed during a kind-two upgrade.

**Telling them apart quickly.** Read the `type` you are leaving. If it ends in `20250522`, plan for a parser review. If it is one of the three current versions, the response blocks your code already handles remain the same.